At a hospital supply distributor on the Enterprise plan, the Owner of the Claude organization is the CIO, who has no time to adjust Claude's Slack setup. Beatriz, a systems administrator, does have time, but nobody wants to promote her to Owner for this one job.

The fitting role is Claude Tag admin. A Claude Tag admin is a member of the Claude organization whose custom role includes the **Claude Tag Admin** permission, which is available on the Enterprise plan.

With a custom role containing that permission, Beatriz can manage bundles, the named sets of connectors, repositories, allowed domains, plugins and instructions that Claude uses for a kind of work. She chooses where those bundles apply and edits workspace and channel settings, all without holding the Owner role.